security@anthropic.com is the address for reporting security issues in Claude Cookbooks. The contributing guide of the anthropics/claude-cookbooks repository words the instruction as "Report security issues privately to security@anthropic.com". It stands beside two other security rules in CONTRIBUTING.md, which forbid committing API keys or secrets and call for environment variables to hold sensitive data.